**Q: Compliance and legal: what goes to Claude in "The AI investment firm"?**

Anthropic's guide gives Claude two jobs at that seat: alert case prep and first-pass reviews. Compliance and legal is placed in the middle office, next to risk management and operations. The team holds on to the call on each case and to negotiation. Under the guide's operating model, then, Claude prepares the case for an alert and does the first review, and people make the decision on that case. Anthropic applies the same pattern at every seat, with routine work going to Claude and judgment staying with people.